The `budget_tokens` field has no place in an adaptive thinking request on the Claude API. Adaptive thinking, in which Claude skips reasoning on requests it can answer directly, takes no token budget and is steered with effort. Including the field produces a 400 `invalid_request_error`:

```text
thinking.adaptive.budget_tokens: Extra inputs are not permitted
```

Delete `budget_tokens` from `thinking`, set effort, and send the request again.